In the Claude API, strict tool use (a tool defined with `strict: true`) backs a tool call with a pair of commitments. First, the `input` object of each `tool_use` block strictly follows the tool's `input_schema`, the JSON schema that describes its arguments. Second, the block's `name` is always valid: it belongs either to a tool provided in the request or to a server tool. Both commitments are tied to one condition, which is that the response's stop reason is `tool_use`. A response that stopped for another reason is outside their scope.